**Mintlify plugin for Claude: pages only, or site structure too?**

Site structure too. The Mintlify plugin's listing on the Claude plugin marketplace gives four key capabilities. Claude can create and edit pages using correct MDX and component syntax. It can restructure the navigation of a Mintlify site. It can update the site configuration. And it can open pull requests containing the changes it made. The first item deals with page content, the second and third with how the site is organized and set up, and the last with how the work is submitted.